With a session ID after it, `ant beta:sessions connect` ties your terminal to a Claude Managed Agents session that has already been created. The `ant` CLI loads the transcript recorded so far and then keeps adding to it while the agent works. From there you can intervene by hand: send a message, interrupt the agent, or allow or deny a tool call that is waiting for approval. The command needs version 1.32.0 or later of the `ant` CLI.

```bash
ant beta:sessions connect sesn_011CZkZAtmR3yMPDzynEDxu7
```